The beta Messages method, `client.beta.messages.create`, carries a streaming Python SDK request that uses server-side fallback, the Claude API beta that retries a refused request on another model. Alongside `model`, `max_tokens` and `messages`, the call takes three more arguments: `fallbacks="default"`, `betas=["server-side-fallback-2026-07-01"]` and `stream=True`.

```python
client = anthropic.Anthropic()

stream = client.beta.messages.create(
    model="claude-opus-5-5",
    max_tokens=1024,
    fallbacks="default",
    messages=[
        {"role": "user", "content": "What makes a format string bug dangerous?"},
    ],
    betas=["server-side-fallback-2026-07-01"],
    stream=True,
)
```